**Q: How does a data-context-extractor skill record whether a table is up to date?**

The template has a Data Freshness section for this purpose. In the data-context-extractor skill, part of the data plugin in Anthropic's anthropics/knowledge-work-plugins repository, that part of the template is a table with three columns: Table, Update Frequency and Typical Lag. Each row covers one of the company's tables.

Below the table, the template supplies a query pattern for checking freshness directly. It returns the largest value of a date column under the alias `latest_data`:

```sql
SELECT MAX([DATE_COLUMN]) as latest_data FROM [TABLE]
```

When the skill is generated, `[DATE_COLUMN]` and `[TABLE]` are placeholders to be replaced.